**Q: To rotate the customer-managed key on my Anthropic Workspace, I assume I create a new key and point `external_key_id` at it. Right?**

That approach won't work, because a Workspace's `external_key_id` is write-once. This field, which the `anthropic_workspace` data source in the Anthropic Terraform provider exposes, holds the ID of the customer-managed encryption key (CMEK) configuration for the Workspace. Once a key is attached to a Workspace, it cannot be detached or replaced with another. Rotation happens on your cloud provider's side instead: you rotate the underlying key in your cloud KMS (key management service), which changes the key material while the `external_key_id` stays the same.